**Is there an Admin API call that shows me which certificates are on one of my MCP tunnels?**

There is one, but it is on its way out. List Tunnel Certificates, a beta endpoint of Anthropic's Admin API, answers `GET /v1/organizations/tunnels/{tunnel_id}/certificates` and returns the certificates registered on the MCP tunnel that you name in the path.

This endpoint is deprecated. It has been superseded by `/v1/tunnels` on the Claude API, and it will be removed after a migration window. Code that already calls it keeps running during that window, but anything you are building now should target `/v1/tunnels` on the Claude API instead of the `/v1/organizations/tunnels` path.